# Worked example: four requests for a Claude connector, four answers

A team runs a remote MCP (Model Context Protocol) server for a recipe service and makes it available in Claude. It began as an authless server, type `none`, which Claude supports by default and which accepts requests from anyone who has the URL. Four requests then came in.

**"Searching recipes should stay open, but saving favorites needs an account."**
The team doesn't have to put every tool behind a login. Lazy authentication lets people use the open tools immediately, and sign-in is requested only once Claude gets to a tool that needs the user's account, which here is the one that saves favorites.

**"New visitors have no account with us when they connect."**
The team can add Claude as a sign-in option. People can then sign up using their Claude account while they connect.

**"A catering company wants its staff connected without a consent screen."**
Connecting an organization's users this way is called auto-connect, and Enterprise Managed Auth is the option that provides it.

**"One customer wants to supply its own OAuth client credentials when it connects."**
This matches the `custom_connection` type, which covers a custom URL or OAuth client credentials entered at connection time. It isn't among the types supported by default, which are `oauth_dcr` (OAuth 2.0 with Dynamic Client Registration), `oauth_cimd` (OAuth 2.0 with a Client ID Metadata Document), and `none`. To use `custom_connection`, the team contacts `mcp-review@anthropic.com`.